`GET /v1/organizations/usage_report/messages` and `GET /v1/organizations/cost_report` are the older usage and cost reports of Anthropic's Admin API, the organization management interface at `https://api.anthropic.com`. Both are legacy endpoints that remain supported. The Anthropic SDKs do not include them, so a program that needs either report has to call it with raw HTTP.